**`--transform` in the `ant` CLI**

`--transform` filters or reshapes a Claude API response before the `ant` CLI prints it. Its value is a GJSON path, an expression that selects parts of a JSON document. On list endpoints, the expression runs against each item individually, not against the envelope that wraps the items.

```bash
ant beta:agents list --transform "{id,name,model}" --format jsonl
```

This command on the beta agents resource prints one JSON line per agent, holding only `id`, `name`, and `model`.